**Q: I'm new to Anthropic's Claude for Financial Advisors plugin. When I run a prospect intake, does the prospect get anything telling them where things stand?**

Yes, Claude writes one for them. The plugin's prospect-intake skill produces three outputs, and the third, output C, is the What-to-Expect Memo. It is a brief, friendly note addressed to the prospect, built from the template `templates/what-to-expect-template.md`. It has three headings:

1. **What We Received** lists the files and accounts reviewed.
2. **What Happens Next** explains that the full proposal is now being prepared from this intake.
3. **Who You'll Hear From, and When** gives the next point of contact and the timeline, both supplied by the advisor.

The memo goes through a compliance review before it can be sent, and nothing is emailed without your explicit approval.